A podcast network has 900 old episode transcripts that need show notes, far more than one conversation can hold. Its developer wants a single agent to split the job among helpers and merge their output, and he wonders whether choosing a different Claude model would give him a version of that capability that is past its trial stage.

The fit is dynamic workflows in Claude Managed Agents. With it, an agent writes a workflow, a program that runs many agents and combines what they return, and starts a workflow run, which is one execution of that program. Changing models doesn't change the status: dynamic workflows are in beta on every model, whether he picks `claude-opus-5-6`, `claude-sonnet-5-6` or `claude-haiku-5-5`.

He turns the feature on with the `workflows` setting in the agent's `multiagent` block and sends the required beta header `managed-agents-2026-04-01`.